Twenty minutes into a background eval of his fitness-coaching chatbot, a developer wants to know whether there is time for lunch. He has been counting lines in the results file by hand and guessing at the time remaining.

The eval scaffold used by the `/claude-api hillclimb` loop already reports this. Its runner prints a progress line every 30 seconds in this form:

```text
k/N done ... ~Ns left
```

The line gives a count of work done against the total and an approximate number of seconds left. The runner mirrors it to `vN/progress.txt` in the current round's directory, so the state of a background run can be read from that file. When he asks in the session how the run is going, the answer comes from this progress line and is kept to a single line.